A junior copywriter at an agency is surprised that one search campaign swallows so much of her week. She wants to explain to her manager why short ad text is such a steady burden.

Anthropic's January 2026 article on its Growth Marketing team lays out the reasons. Google's responsive search ads alone demand 15 unique headlines, the article says, and that copy needs refreshing every few weeks while still maintaining brand voice and conveying value propositions. Austin Lau, a growth marketer at Anthropic, added that "when you're operating at this level, you need to refresh your copy very, very frequently." He also said that "the copy requirements for Google are less flexible due to the strict character counts." Volume, frequent refreshes and tight length limits were the problem that Lau later addressed with a copy workflow built in Claude Code.